Rafael runs a small translation bureau and has wired an agent to two slow jobs, a glossary build and a layout export. The model paused while both were in progress, and now the glossary is finished. He has to decide where to attach its output: to the pause, or to the job that produced it.

The pause was a call to the wait tool, `BetaWaitTool20261101`, in the Claude beta Messages API. The request that follows a `wait` call carries two kinds of answers. First, the `wait` call gets a `tool_result` of its own. Second, each ready result goes in as a `tool_result` with the `tool_use_id` of the call that it belongs to. Rafael's request thus holds one `tool_result` answering `wait` and another carrying the glossary output under the glossary call's `tool_use_id`. Had the export also finished, it would be a third, under its own call's ID.